Three charts are on a greenhouse manager's wish list: a temperature trend with thousands of sensor readings, a comparison of 80 plant varieties, and a cloud of dots relating humidity to yield. He wonders how much each chart should hold.

The build-dashboard skill in the data plugin of Anthropic's knowledge-work-plugins repository sets a performance limit for each chart type in its HTML dashboards:

- Line charts stay under 500 data points per series, with downsampling (reducing the number of points) if needed.
- Bar charts stay under 50 categories.
- Scatter plots are capped at 1,000 points, with sampling for larger datasets.

Under these guidelines, his temperature line would be downsampled to fewer than 500 points per series. His 80 varieties exceed the bar chart limit, so fewer than 50 would appear. The humidity plot would show a sample if it has more than 1,000 points.